# Worked example: a cache-inclusive input token total from Claude Code telemetry

Suppose a Claude Code request produces a `claude_code.llm_request` span, exported through OpenTelemetry, with these illustrative values:

| Attribute | Value |
| - | - |
| `input_tokens` | 1,200 |
| `cache_read_tokens` | 18,000 |
| `cache_creation_tokens` | 2,500 |

The 1,200 in `input_tokens` leaves out tokens read from or written to the prompt cache. The same exclusion applies to `input_tokens` on the `api_request` event and to the `"input"` type of the `claude_code.token.usage` metric. The OpenTelemetry GenAI semantic conventions, by contrast, recommend an input total that includes cache reads and writes.

**Route 1: add the attributes.** On the span or the `api_request` event, add all three: 1,200 + 18,000 + 2,500 = 21,700 tokens.

**Route 2: read the total.** With Claude Code v2.1.331 or later, read `gen_ai.usage.input_tokens` from the `claude_code.llm_request` span.

**Route 3: use the metric.** From `claude_code.token.usage`, add the `"input"`, `"cacheRead"`, and `"cacheCreation"` types.

The conventions also have separate attributes for the two cache figures. The 18,000 in `cache_read_tokens` maps to `gen_ai.usage.cache_read.input_tokens`, and the 2,500 in `cache_creation_tokens` maps to `gen_ai.usage.cache_write.input_tokens`. Older versions of the conventions call the cache write attribute `gen_ai.usage.cache_creation.input_tokens`, so write the 2,500 under whichever name your backend expects.